A reviewer turns down an agent's request for network access from an OpenShell sandbox and types a note saying the path is too broad. NVIDIA's OpenShell Policy Advisor guide (v0.1.2) sets out what follows when `GET /v1/proposals/{chunk_id}/wait` returns `status: "rejected"`. The agent reads `rejection_reason`, which is what the reviewer typed, and `validation_result`, the gateway prover's verdict, which often explains a reject driven by automated checks. If either has content, the agent addresses that specific feedback in a revised proposal. If both are empty, it drafts something materially different or asks the user.

Two other outcomes have their own rules. On `status: "pending"` with `timed_out: true`, the agent calls `/wait` again. On any non-2xx response, it surfaces the problem to the user and does not retry the denied action without approval.